A litigation associate is about to lean on an AI-assisted research answer and wonders what stands behind it besides a language model. For Westlaw, Thomson Reuters' legal research product, CTO Joel Hron gave an explanation in Anthropic's July 8, 2026 article. He said the reason a lawyer can rely on a Westlaw answer is not the model on its own. He named three other things: decades of curated case law, the work of 2,700+ domain experts across the globe who annotate and enhance that content every day, and the evaluations Thomson Reuters builds on top of models like Claude. Hron also made clear where responsibility sits: "That human professional is still the one who is accountable for the end work product." By his account, the associate remains answerable for whatever gets filed or sent.